# How to handle one optional tool call at a time with the Claude Messages API (beta)

Tools in `POST /v1/messages` suit workflows that run client-side tools and functions. They also work whenever you want the model to emit a particular JSON structure. These steps cover the first case, for an assistant that has a `get_stock_price` client tool in its `tools` array and should call it only when needed.

1. **Let the model decide.** Set `tool_choice` to type `auto`, so the model determines whether to use tools.

2. **Limit the number of calls.** The optional boolean `disable_parallel_tool_use` defaults to `false`. With `auto`, a value of `true` means at most one tool use, so your code must also handle a response with none.

```json
{"tool_choice": {"type": "auto", "disable_parallel_tool_use": true}}
```

3. **Look for a `tool_use` block.** For a question about the S&P 500, the model may return:

```json
{
  "type": "tool_use",
  "id": "toolu_01D7FLrfh4GYq7yT1ULFeyMV",
  "name": "get_stock_price",
  "input": {"ticker": "^GSPC"}
}
```

4. **Run the tool yourself.** A client tool is executed by the caller, using the block's `input`.

5. **Send the result back if the model needs it.** This step is optional. The `tool_result` block belongs in a subsequent `user` message, and its `tool_use_id` matches the `id` from step 3:

```json
{
  "role": "user",
  "content": [
    {
      "type": "tool_result",
      "tool_use_id": "toolu_01D7FLrfh4GYq7yT1ULFeyMV",
      "content": "259.75 USD"
    }
  ]
}
```